PKCE stands for Proof Key for Code Exchange. According to the `zoom-oauth` skill in the Zoom plugin for Claude, it is defined in RFC 7636 and is pronounced "pixy". The skill brings it up for public clients, which are apps such as mobile apps and SPAs that cannot keep secrets, and it adds PKCE to Zoom's authorization code flow for those clients.